The Delegation-Diligence loop, which means deciding what to hand to AI and then owning the result, can be practiced from start to finish with your own data. Claude Academy's AI Fluency for Small Businesses course lays out a sequence. Choose one real business document that you have already looked at and have some familiarity with, such as a sales report, customer feedback summary or inventory list. Prepare it safely for AI. Then evaluate and own what comes back.